Sharing a data story as a single page is possible with the Zebra BI plugin for Claude. The output is one Claude artifact page carrying the story's Zebra BI charts. Readers find the key message and the KPIs (key performance indicators) on it, a section for each supporting message accompanied by its chart, and a pointer on where to look next. The skill that produces this page is story-artifact.